Hannah, an MBA student, opens an empty spreadsheet to value a company from its future cash and cannot decide which tab to build first.

The initiating-coverage skill in Anthropic's financial-services repository includes a valuation reference that sets out Discounted Cash Flow (DCF) analysis in eight steps:

1. Analyze historical financials.
2. Build revenue projections.
3. Project operating expenses.
4. Calculate unlevered free cash flow.
5. Determine terminal value.
6. Calculate the weighted average cost of capital (WACC).
7. Discount cash flows to present value.
8. Calculate enterprise value and equity value.

Later steps use the results of earlier ones. Revenue and expenses give EBIT, which starts the cash flow calculation. The discounting step needs the cash flows, the terminal value and WACC. Hannah therefore begins with the company's past financial statements.